An open-source maintainer has patched her Model Context Protocol (MCP) client's header code three times, once each for accented names, stray tabs and pasted line breaks. She wants a single ordered routine in place of scattered fixes.

SEP-2243 (created 2026-02-04, Final) supplies one for the Streamable HTTP transport. Before a tool parameter marked `x-mcp-header` is mirrored into an `Mcp-Param-{Name}` header, clients MUST apply these rules in order:

1. Type conversion: turn the value into a string.
2. Whitespace check: Base64-encode if it starts or ends with a space or tab.
3. ASCII validation against 0x20-0x7E: Base64-encode if non-ASCII characters appear.
4. Control character check: Base64-encode if 0x00-0x1F or 0x7F is present.

Encoded output takes the form `=?base64?{Base64EncodedValue}?=`. A plain value that already looks like that wrapper must be encoded too. The SEP preserves the accepted design; the current MCP specification is authoritative.